**A pairing session on the self-hosted Claude Managed Agents sandbox migration**

Priya walked Tom through three steps of moving self-hosted Claude Managed Agents sandboxes on Google Kubernetes Engine (GKE) from the Agent Sandbox `v1alpha1` API to `v1beta1`.

**Tom:** What does "switch each environment", step 3, involve?

**Priya:** Working from the top directory of the server's release archive, we delete the warm pools, upgrade the sandbox chart, and restart the dispatcher and any egress gateway. Every environment uses its own namespace, Helm release, values files and `--set` options.

```bash
kubectl -n cma delete sandboxwarmpools --all
helm upgrade cma kubernetes/chart --namespace cma -f cma-values.yaml --wait
kubectl -n cma rollout restart deployment
```

**Tom:** Is step 4 per environment too?

**Priya:** No, its loop spans the cluster and stores every object as `v1beta1`. If another application uses Agent Sandbox, its objects get migrated first.

```bash
for type in sandboxes.agents.x-k8s.io sandboxclaims.extensions.agents.x-k8s.io \
  sandboxtemplates.extensions.agents.x-k8s.io \
  sandboxwarmpools.extensions.agents.x-k8s.io; do
  kubectl get "$type" -A \
    -o jsonpath='{range .items[*]}{.metadata.namespace} {.metadata.name}{"\n"}{end}' |
    while read -r namespace name; do
      kubectl -n "$namespace" patch "$type" "$name" --type=merge -p '{}'
    done
done
```

**Tom:** Does one pass finish it?

**Priya:** The output decides. We fix whatever caused a refused patch and repeat until all lines end in `patched (no change)`.

**Tom:** Step 5 records `v1beta1` as the only stored version. What remains for step 6?

**Priya:** Owner references. We run this loop for each environment's namespace, so that deleted sandboxes leave no volumes or Secrets behind.

```bash
for object in $(kubectl -n cma get pvc,secrets,pods,services -o jsonpath='{range .items[?(@.metadata.ownerReferences[0].apiVersion=="agents.x-k8s.io/v1alpha1")]}{.kind}/{.metadata.name} {end}'); do
  kubectl -n cma patch "$object" --type=json -p '[{"op":"replace","path":"/metadata/ownerReferences/0/apiVersion","value":"agents.x-k8s.io/v1beta1"}]'
done
```

**Tom:** Our admission policy may refuse edits to Secrets.

**Priya:** Then we drop `secrets,` from the loop. Afterward, whenever a sandbox from before the move is deleted, we delete the Secrets whose names start with `<sandbox-name>-nonce`. Otherwise its session can't get a new sandbox.